**Q: My agent often makes several tool calls in one go, and I want to remind it of our coding conventions afterward. Is there a way to do that once for the group and not after every single call?**

In the TypeScript Claude Agent SDK, the `PostToolBatch` hook fits this. A hook is a callback that the SDK runs on an agent event, and `PostToolBatch` fires when a full batch of tool calls resolves. It runs once per batch, before the next model call, so injecting conventions once for the whole batch is a natural use for it.

Compare `PostToolUse`, which fires when an individual tool call succeeds. `PostToolBatch` is TypeScript-only, so the Python Agent SDK doesn't offer it, while `PostToolUse` is available in both languages.